**Troubleshooting: a decomposed Claude agent misses the same case every time**

**Symptom.** After an agent is split into cheap fact-gathering subagents and one deciding call, cost drops sharply but one eval case fails in every trial. The Claude Cookbook's cost optimization guide (August 9, 2026) recorded this with five Haiku subagents and a Sonnet decider handling auto claims: claim CLM-003, a routine one, was denied in both trials.

**First check: did the subagents report the needed facts?** In the guide's run they had. Their findings included that the unauthorized driver was the policyholder's son, who lived at home.

**Second check: did the decider have the rule those facts trigger?** It did not. The decider worked from a rule card, a short list condensed from the underwriting manual. The card listed the relevant exclusion but omitted the exception that the manual attaches to it, so the decider denied a claim that the full manual would have approved.

**A fix that does not last.** Restoring the missing clause would have passed that ten-claim eval. The manual holds dozens of similar carve-outs, though, and a later claim would run into a different omitted one. Flattening a manual into a rule list is the point at which decomposition loses accuracy.

**What to do.** Treat the configuration as failed. The guide does not count a cheap but slightly wrong setup as an optimization when it misses the quality bar, and catching that failure mode is the reason the eval exists. Go back to the cheapest configuration that passes every case and combine further cost levers from there. In the saved run, that was Sonnet at medium effort with auto caching on, at 10/10. Agent loops are nondeterministic, so a local run may point to a different configuration.